Building a searchable database of legal information, managing a portfolio of contracts, or running compliance checks all depend on knowing who signed each document, which dates apply, and which terms and clauses it contains. Collecting those items can be automated. Claude extracts and categorizes this kind of metadata from legal documents, and needing that automated extraction is a key reason to choose Claude for legal summarization.